**Question:** Writing a postmortem. One of our Claude API services broke in mid-September 2025, right when Anthropic moved everything under the Claude brand. Did they swap endpoints or header names on us?

**Answer:** No, so look for the cause elsewhere. The brand consolidation of September 16, 2025 touched naming and URLs across the platform and its documentation. The Anthropic Console became the Claude Console, for instance, and Anthropic Docs became Claude Docs. The developer interfaces were left exactly as they had been: API endpoints, headers, environment variables and SDKs all stayed the same. Anthropic said at the time that existing integrations would keep working without any changes, which means the rebrand required no code edit on your side.